After hours of debugging a data pipeline with Claude Code, Hana wants to shrink the conversation and keep going. She is about to write up her own recap and paste it into a fresh session.

The `/compact` command in Claude Code does that work for her:

```
/compact
```

It replaces the conversation with a structured summary, and most startup content, such as the project-root CLAUDE.md and auto memory, reloads automatically afterward.

In an illustrative example session, the context window held 22,225 tokens before `/compact` and 10,195 tokens after it. What remained was the startup content, a 1,725-token conversation summary and the body of one invoked skill, `/commit-push`. Hana shouldn't expect those exact figures, because real counts vary with CLAUDE.md size, MCP servers and file lengths.